Hana runs a Kubernetes cluster for an insurance software team. To save effort she plans to put the component that launches Claude Code runners in the same namespace as the runners, just as she locks down outbound traffic there.

That placement is wrong for a deployment with the self-hosted Agent Proxy. The orchestrator and its `spawn-runner` hook, which starts Claude Code self-hosted runners, send traffic that skips the proxy, and they need direct access to the Anthropic API.

Hana should run them in a namespace without runners. Outside Kubernetes, the equivalent is a machine without sessions. In both cases they belong outside what the runner egress rule selects, that rule being the restriction on outbound traffic from runners and their sessions. She then gives the orchestrator and hook direct access to the Anthropic API.